Suggested-task cards in the Code tab had one fewer option for users in third-party deployments after Claude Desktop v2.31226.0 (2026-10-08). The release took it away because it was something those deployments are unable to use. The option that disappeared from the cards was labeled "Send to cloud".